**Who sees a web search query in Claude Desktop on 3P**

Two parties see each search made in Claude Desktop on third-party (3P): the configured search backend, which receives the query, and the inference provider, which sees it in the conversation because the model itself emits the search call. That holds for provider-native, built-in, gateway-side and remote MCP search alike. What an administrator can control is the backend's location. Keeping it in the network takes a search index inside the organization's boundary, reached through a self-hosted MCP or `provider: "custom"`.